With no data tools of its own, the router in the support-desk example had nothing to rely on except the evidence list that came back inside the result from `diagnostics`. It therefore could not verify the conclusion against data during the as-tool example run in anthropics/single-agent-loop-kit, a gap the run's README acknowledges. That verification by the main agent is something the kit's runbook calls for when a subagent is called as a tool, in step 4.